An operations engineer at a freight company runs long agent jobs overnight with the Python Claude Agent SDK. In the morning he wants a timeline showing when a run started, when compaction happened, and whether the host process was going down.

Those events arrive as `SystemMessage` objects, which report session lifecycle events. The `subtype` field tells them apart:

- `"init"`: session metadata for the run
- `"compact_boundary"`: fires after compaction
- `"informational"`: plain-text status banners from the loop
- `"worker_shutting_down"`: the host is exiting or Remote Control disconnected

```python
from claude_agent_sdk import query, SystemMessage

async def main():
    async for message in query(prompt="Summarize this project"):
        if isinstance(message, SystemMessage):
            print(f"Lifecycle event: {message.subtype}")
```

If he ports the job to TypeScript, only `"init"` remains a subtype of `SDKSystemMessage`; the other three are separate types in the `SDKMessage` union.